**Temp and the browser caches compared in srt on Windows**

The Windows (alpha) support of Anthropic Sandbox Runtime (`srt`) has a profile read grant, which opens parts of a user's profile to sandboxed commands. Its exclusions are either protected paths (credentials, keys or tokens, never granted and denied explicitly to the sandbox group) or left ungranted without being closed. The temporary directory and the browser caches under `Microsoft\Windows` fall on opposite sides of that line.

| | `%LOCALAPPDATA%\Temp` | Browser caches under `%LOCALAPPDATA%\Microsoft\Windows` |
| --- | --- | --- |
| Kind | Ungranted, not closed | Protected |
| Readable through the grant | No | No |
| Explicit deny | No | Yes |
| Session may grant a directory inside | Yes | No |

Every program drops files in `Temp`, so the grant makes nothing there readable. The directory is not secret as a whole, however, and sessions stage directories of their own in it, as the library does for its trust bundle. A session may therefore open a directory inside it through `filesystem.allowRead` or `allowWrite`. The only refusal is for a grant of `Temp` itself or of a directory above it, which would cover everything it contains.

The caches get the stricter treatment because they hold cookie and history databases and pages fetched with the user's sign-ins, and nothing stages a session directory in them. `Windows\INetCookies`, `Windows\INetCache` and `Windows\WebCache` are protected under `%LOCALAPPDATA%\Microsoft`, along with `IdentityCache`, `TokenBroker` and `OneAuth`. Windows' `Credentials`, `Protect`, `Vault`, `Crypto` and `SystemCertificates` stores are protected under both `%APPDATA%\Microsoft` and `%LOCALAPPDATA%\Microsoft`, and so are the registry hives: `NTUSER.DAT*`, `ntuser.ini`, `ntuser.pol` and `%LOCALAPPDATA%\Microsoft\Windows\UsrClass.dat*`.